**Q: How does /demand-intake in the claude-for-legal repo work out whether my demand letter counts as protected settlement talk?**

Question 12 of the skill's strategic block, settlement-communication posture, tells Claude to research the settlement-communication protections that apply in the forum. That means FRE 408 in federal court and the state equivalent otherwise. Claude is then to determine which kind of letter this is: a settlement communication that should be protected, or an assertion of rights that shouldn't be.

The intake file records the result, protected or not in the forum, with reasoning. As with every output of the litigation-legal plugin, it is a draft for attorney review rather than a legal conclusion.